Tomas maintains the hooks that his organization, which is under HIPAA, distributes for Claude Code. He asks whether the company's own hooks will be stopped from calling blocked tools the way employees' personal hooks are.

The `hipaa-default` mod, which holds plugin and hook calls to an administrator's blocks and denies, lets the organization's own code pass. It learns ownership from `next.origin.isOrganizations`. A settings hook known as the organization's goes through.

Two limits apply. First, ownership has to be established: a hook whose owner could not be told is refused just like a person's or a repository's hook. Second, passing the mod does not open everything. A connector that the organization blocked still refuses these calls at its gateway, even when they come from the organization's own code.